**Q: We use a self-hosted Agent Proxy with our Claude Code self-hosted environment. What changes when we move to on-demand runners?**

Three things need attention. First, give the orchestrator, the process that runs your `spawn-runner` hook for each queued session, the proxy's address:

```bash
claude self-hosted-runner orchestrator \
  --environment-secret-file /etc/claude/environment-secret \
  --hooks-dir /etc/claude/hooks \
  --agent-proxy-url https://<proxy-host>:8443
```

Second, pass the address along. The `spawn-runner` hook receives it as `SELF_HOSTED_RUNNER_AGENT_PROXY_URL`, and the hook must set that variable on each runner it starts. Third, on a new setup, put the runner egress rule in place before the first runner starts. Self-hosted environments are in public beta on Team and Enterprise plans.